**Q: Two small wishes for the commercial-legal plugin: I'd love to skip the check-in before each review, and I want every NDA result to tell people where to send it. Can I set those?**

Both are settings in the practice profile, the editable team document of the commercial-legal plugin in Anthropic's claude-for-legal GitHub repository. Under "Review preferences" you'll find:

```
confirm_routing: true   # Set to false to skip routing confirmation and proceed automatically
```

Routing here means which skills will run on a contract. Change the value to false and the review proceeds without that confirmation.

Under "NDA triage preferences", `closing_action` holds the instruction you want appended to every NDA triage output. Using the template's own example text, it would look like this:

```
closing_action: "Forward this output and the NDA to your contracts manager."
```